**Q: Surely the quickest way to get a bouncing heart for Slack is to render the heart emoji from a font, or grab a ready-made graphic from the skill. Is that what Anthropic's slack-gif-creator does?**

It rules out both shortcuts. The slack-gif-creator skill, which Anthropic publishes in the anthropics/skills GitHub repository, tells Claude not to use emoji fonts, and the reason it gives is that they are unreliable across platforms. It also tells Claude not to assume that pre-packaged graphics exist in the skill.

For graphics made from scratch, the skill points to PIL `ImageDraw` primitives such as `draw.ellipse` and `draw.polygon`. For a complex shape like a heart, it advises combining polygons and ellipses.